**Connect a different *service* credential** is the option in Claude Tag (Claude working in Slack channels) for giving one workspace or channel its own credential for a service Claude already holds a credential for. An admin with the Owner role or the Claude Tag Admin permission opens that place's page and finds the option under the service's name in **Connect new**. If the place already had its own credential for the service, the new one replaces it. If the place inherited the service from its workspace or from **Slack**, Claude uses the new credential there instead of the inherited one.